The StockPilot `supplier-selection` skill, published in Anthropic's anthropics/cwc-workshops repository, offers lead-time guidance for each of the workshop's simulated warehouses. For WH-WEST (Reno), it says most suppliers ship from east-coast distribution centers, so Claude should add +2 days to the catalog lead time. The skill calls this a rule of thumb that applies unless a supplier note says otherwise. It also has entries for WH-EAST (Carlisle) and WH-CENTRAL (Kansas City).